During a trial of new approval rules, Mei, who maintains a data pipeline repository, notices that a pull request went through the GitHub merge queue although its approval check ended neutral. She had assumed anything short of a pass would hold it.

The check comes from Claude Approvals, which reports who has to approve a pull request under the repository's policy file. Approvals doesn't evaluate commits that a merge queue creates. When the pull request was last evaluated in observe mode, meaning the policy wasn't being enforced, the check on the queue's commit normally ends neutral, and GitHub counts neutral as passing.

Mei can recognize this case by the check's title, which starts with **(observe mode)**. Otherwise the queue commit is normally marked as passed and titled **Stamped for merge queue**. Once she enforces the policy, she should rerun the check on open pull requests before queuing them.